A private equity associate has been handed several years of a target's accounts and needs a picture of past performance before anyone forecasts the future. She is unsure how far back to look and what to measure.

The historical analysis step of the `dcf-model` skill, from the model-builder plugin in Anthropic's financial-services GitHub repository, covers 3-5 years. It tells Claude to analyze and document five areas. Revenue growth trends cover the compound annual growth rate (CAGR) and its drivers. Margin progression tracks gross, EBIT (earnings before interest and taxes) and free cash flow (FCF) margins. Capital intensity is depreciation and amortization (D&A) and capital expenditure (CapEx) as % of revenue. Working capital efficiency is net working capital (NWC) changes as % of revenue growth. Return metrics are trends in return on invested capital (ROIC) and return on equity (ROE). Summary tables then show last-twelve-months (LTM) metrics.